An engineer planning a review of a database gateway worries that checking every group of three or four settings would never finish. The configuration interaction audit in the Claude Security plugin for Claude Code does not attempt it.

Claude analyzes only connected combinations, meaning options that the code ties together, for example through a predicate that references both. Each connection is recorded along with its connecting code. Moving from pairs to triples happens under one condition: a pair analysis exposes a third option term in the same guard. Blind enumeration is never a reason to escalate.

Suppose Claude is examining two gateway options that share a guard and finds that the guard tests a third option as well. That trio is then analyzed. The rule exists because the combination space over N options is exponential, while joint effects arise where the code connects option values.